**The `@app.event("message")` handler**

`@app.event("message")` registers the Bolt for Python handler that lets thread replies continue a Claude Managed Agents session in the Claude Cookbook's Slack data analyst bot, with no new mention required. It calls `ack()` to confirm receipt to Slack. It skips events with a `subtype` (edits and deletes, for example), a `bot_id`, no `thread_ts`, or a thread absent from `thread_sessions`, the bot's thread-to-session map. Remaining replies go to `continue_session`, which sends the next turn, on a background thread.

```python
@app.event("message")
def on_thread_reply(event, ack):
    ack()
    thread_ts = event.get("thread_ts")
    if event.get("subtype"):
        return
    if not thread_ts or event.get("bot_id") or thread_ts not in thread_sessions:
        return
    threading.Thread(
        target=continue_session,
        args=(thread_sessions[thread_ts], event["channel"], thread_ts, event["text"]),
    ).start()
```